**JWT, ZAK and OBF tokens for Zoom meeting bots**

JWT, ZAK and OBF are the tokens a Zoom meeting bot may need, and the Zoom plugin's meeting-bots guide assigns them by meeting type. The JWT authenticates the Meeting SDK and is required in every case. Your own meetings need JWT + ZAK. External meetings before Feb 2026 need JWT only, and external meetings after Feb 2026 need JWT + OBF. The ZAK and OBF tokens go into fields of the join parameters:

```cpp
// For own meetings: Use ZAK token
param.userZAK = zakToken;

// For external meetings (after Feb 2026): Use OBF token
param.onBehalfToken = obfToken;
```